**Breakpoints missing from a forked thread's first request**

After copying a message thread (beta) with `thread.fork()` (`thread.Fork()` in C# and Go, `$thread->fork()` in PHP), a developer inspecting the fork's first request won't find the breakpoints once set on old turns. The SDK thread helper leaves them out any time it resends earlier turns to Claude's Messages API, replays included. It doesn't touch `system`, `tools`, the newest messages, or the top-level setting. The field in question is `cache_control`.